**I'm new to Claude Code and honestly don't yet know how my problem should be solved. Should I start a cloud session and let Claude figure it out?**

Start locally instead. Exploratory work, where you are still working out how to solve something or comparing different approaches, fits a local Claude Code session in Claude Desktop, your terminal, or your IDE. There you can reshape your request as you learn, and the back-and-forth with Claude helps bring out requirements that weren't obvious at the beginning. A cloud session runs on cloud infrastructure without your active supervision, so it is the stronger choice when you can already describe exactly what needs doing and don't expect to steer Claude along the way.